**Deployment and logs in the long-horizon coding agent pipeline**

Output from the agent subprocess was visible in CloudWatch via Python logging/OTEL, and two separate workflows handled deployment. Getting the app built and onto CloudFront was the job of deploy-preview. Building shared/backend code, running CDK tests and deploying the stack fell to deploy-infrastructure. All three items were listed as working on 2026-02-26 in the CLAUDE.md of riv2025-long-horizon-coding-agent-demo, Anthropic's archived repository built for the AWS re:Invent 2025 demo.